**Matching older Remote Control error text to current wording**

Anyone who saw `no OAuth token available for recovery (code <N>)` in Claude Code was on a version earlier than v2.1.224, and that Remote Control error now reads `JWT refresh failed: no OAuth token — run /login`. The older text `OAuth token refresh failed — re-authenticate, then re-enable Remote Control` dates from the same period and became `OAuth token refresh failed — run /login to re-authenticate`. Versions before v2.1.225 didn't have `OAuth token unavailable`, `Claude.ai login expired`, or `Claude.ai login was rejected`, since that release introduced all three.